**`web_search_20260209` and later: ineligible by default**

`web_search_20260209` and later versions of Claude's web search tool use dynamic filtering, which relies on code execution. By default they are not eligible for HIPAA readiness, Legacy zero data retention (ZDR) or Enterprise Frontier Safeguards ZDR (in beta), although the `web_search` tool on `/v1/messages` is otherwise eligible for all three. Dynamic filtering is turned off with this setting on the tool:

```json
"allowed_callers": ["direct"]
```